A puzzle-hunt organizer keeps unreleased solutions in the agent's workspace. Since the only reachable destination is Anthropic's own API, the developer considers the solutions sealed in.

They are not. The `cma-sandboxes` Helm chart for self-hosted Claude Managed Agents (beta) decides which hosts a sandbox can reach, and it has no say over what is sent to them. Code inside the sandbox can call `api.anthropic.com` with a Developer API key of its own, then use a feature that contacts other servers, such as the MCP connector, to pass data onward.

Closing this route takes two measures together. Place a proxy outside each sandbox that forwards only that session's calls to the API, and block every other route to the API. Anthropic's NVIDIA OpenShell sandbox example in `anthropics/claude-quickstarts` shows the approach with a spawn script.